Several engineers at Oskar's company edit the same support agent. To track changes, he has been appending "v2" and "v3-final" to a notes file by hand, and the labels no longer match what is deployed.

Managed Agents already counts for him. The agent object that the Claude API returns from `POST /v1/agents` (beta, with `anthropic-beta: managed-agents-2026-04-01`) has a `version` field holding the agent's current version. It is an int32 number that starts at 1 and increments when the agent is modified. The same object carries `updated_at`, a timestamp in RFC 3339 format, the format also used by `created_at` (for example `2026-03-15T10:00:00Z`).

Oskar can log these fields next to the agent's `id` and compare the number with one he stored earlier:

```bash
jq '{id, version, updated_at}' agent.json
```